**Read, default, modify, save in an email agent action**

Recording an expense in the anthropics/claude-agent-sdk-demos email agent takes four steps in TypeScript. First, the handler loads the persistent dashboard data. If nothing is stored yet and `null` comes back, it starts from an object with empty `expenses`, `income`, `categories` and `monthlyTotals`. Next it changes that object, adding the expense and adjusting the category and monthly totals. Finally the complete object is written back. The specified example that follows this pattern is the `add_expense` action, using these calls:

```typescript
let state = await context.uiState.get<FinancialDashboardState>(stateId);
// apply the empty default if null, then modify state
await context.uiState.set(stateId, state);
```